**Q: What's the difference between adaptive and enabled thinking, and are thinking tokens separate from my output limit?**

They are not separate: in the Claude API, thinking tokens count toward your `max_tokens` limit.

The two modes of the `thinking` parameter differ in who sets the amount. With adaptive thinking, Claude decides when and how much to think:

```json
{"thinking": {"type": "adaptive"}}
```

With `"enabled"`, which is manual extended thinking, you set a `budget_tokens` of at least 1,024:

```json
{"thinking": {"type": "enabled", "budget_tokens": 1024}}
```

Support varies. Which `type` values are accepted, and what happens when you omit `thinking`, depend on the model, so a setting that one model accepts may not carry over to another. The beta `POST /v1/messages/count_tokens` endpoint accepts `thinking` as well.